**Planning a year of upkeep**

How long do the credentials last, and where are the ceilings? A developer at a music-licensing company asks both questions while drafting a maintenance calendar. Claude reaches her catalog-lookup MCP server over a private route, and she expects to add more servers later.

That route is an MCP tunnel in Claude Enterprise, and tunnels have limits that include credential lifetimes and maximums. The Limits and credentials reference for Claude Enterprise MCP tunnels lists them, so she builds her calendar and growth plan from those figures.

A separate OAuth setting affects whether members stay connected after sign-in. With **Tunnel OAuth configuration**, the connector setting that holds the sign-in URLs, **Requested scopes** should include `offline_access` if the authorization server's metadata lists it. An example value is `openid docs:read docs:write offline_access`.